**Briefing: a Twilio product director on agent memory and Managed Agents**

**Context.** Anthropic asked Michael Carpenter, Director of Product at Twilio and builder of the Feature Factory development system on Claude Code, how he weighs building his own memory and dreaming systems against adopting managed infrastructure.

**His framing.** Carpenter does not treat the question as standard "build versus buy." His approach is to build core pieces or a minimum viable product (MVP) and then integrate. He built local memory and dreaming himself because, as he sees it, the patterns are really just API calls and deep integration into a workflow requires understanding the abstraction first.

**Where scale matters.** He separates two problems with different "right answers." Memory for a single developer is a file-system problem. Multi-tenant agent memory with audit trails is an infrastructure problem.

**What building it gave him.** Carpenter said he knows exactly what dreaming costs his team, what memory search latency looks like and which curation rules really matter. This lets him evaluate Managed Agents from first principles, not from the docs or theory. He spoke of a move conditionally: if they move to managed infrastructure, it will be for the right reasons. Because they had mapped the problem space themselves, he said, Anthropic's announcement was "validation, not revelation."

**Related advice.** Capturing knowledge also features in his guidance for a first serious Claude Code project. He says to document what burns you, automate what you forget, and build the knowledge flywheel, his term for a mechanism that captures learnings as work proceeds, before it is needed. His condition is that the capturing system has to be lower-friction than the discipline it replaces.